**Comparison: the On-Call Kit's alert loop and an incident with no alert**

Anthropic's On-Call Kit, published on GitHub as anthropics/oncall-kit, describes a loop that begins when an alert fires. One of its test fixtures, the thread INC-2029, tells a story in which that first step never happens. The file is `test-fixtures/corpus/threads/INC-2029.md`, dated 2026-05-09, and it carries the label "FICTIONAL — test fixture". It records no real outage.

| Stage | The loop in the kit's README | The fictional INC-2029 thread |
|---|---|---|
| Detection | An alert fires. | Nothing alerts; Sam Wu notices at 13:20 that staging looks 3 hours behind main. |
| Investigation | Claude posts a first-pass diagnosis with a link behind every claim. | Dan Kovac finds the staging deploy pipeline stuck since 10:14. |
| Action | A human decides what to do. | Dan kicks the stuck step. |
| Follow-up | Claude watches the fix land and writes down what was learned. | Dan confirms that staging caught up and notes the monitoring gap. |

The gap that Dan names is the absence of any alert on deploy lag for staging, that is, on how far the staging environment has fallen behind the main branch. Because the invented team lacked that alert, a colleague waiting for a change to ship found the stalled pipeline before any tool did. Dan's closing words are "humans were the alarm today."

INC-2029 has the shape of a team chat conversation about an incident. According to the README, the kit's guided setup drafts a team's playbooks from that team's own incident history, including alert threads, so the playbooks are not written from scratch. The README also states that the kit is a reference implementation, not maintained and not accepting contributions.